**"No Audio Callbacks" in the Zoom raw audio capture guide**

"No Audio Callbacks" is one of the common issues listed in the Zoom plugin's raw audio capture guide for the Zoom Video SDK on Windows. The guide gives the cause as audio not being connected. Its fix is to connect audio in the `onSessionJoin()` delegate callback by calling `startAudio()` on the SDK's audio helper.

```cpp
void onSessionJoin() override {
    sdk->getAudioHelper()->startAudio();
}
```